The current value of `tunnel.connectTokenSecret` is worth writing down before you edit it. On a Helm install of a Claude Enterprise MCP tunnel where you store the connect token yourself, it names the Kubernetes Secret that holds the leaked token, and you delete that Secret at the end of the replacement. After switching to the new Secret, don't set the old name again, and don't roll back to a revision that names it.